**If the Compliance API settings call says "not found in this organization's hierarchy", that proves the organization doesn't exist, right?**

It proves nothing about existence. `GET /v1/compliance/organizations/{organization_id}/settings` sends this 404 `not_found_error` for three separate reasons: the `organization_id` is outside the set of organizations your key covers, the value is not a valid UUID, or the settings endpoint has not been enabled for your parent organization.

```text
organization `91012d09-e48b-438e-a489-1bebfd8fa6f9` not found in this organization's hierarchy
```

The body is identical for all three on purpose, so that a caller cannot use the 404 to learn whether an organization exists. Parsing the response will not tell you which case you hit, so begin by checking the ID against List organizations.